**How to start a leveraged buyout model with `/lbo`**

This how-to covers the `/lbo` slash command from the financial-analysis vertical plugin in Anthropic's anthropics/financial-services repository on GitHub. LBO is short for leveraged buyout.

**Step 1: Decide what to pass in.** The command accepts an argument, and its hint reads "[company name or deal details]". You can therefore type the name of a target company or details of the deal after the command.

**Step 2: Run it with a company name if you have one.** When a company name arrives as the argument, the command tells Claude to use that name.

**Step 3: Or run it bare and answer the questions.** When no company name is provided, the command tells Claude to ask you for two things: the target company and the deal parameters. Have both ready if you type `/lbo` alone.

**Step 4: Let the skill load.** On either path, the command directs Claude to load the skill named `lbo-model` and build a leveraged buyout model for the company or deal you specified.

**Step 5: Review the result.** Anthropic's README for the repository says that its agents draft analyst work product for review by a qualified professional, that they do not make investment recommendations or execute transactions, and that nothing in the repository is investment, legal, tax or accounting advice. Verifying the output is the user's responsibility.